**Is 20 images the maximum for a Claude API request?**

*I hit a cap of 20 pictures on claude.ai, so I've been splitting my API calls into groups of 20 too. Necessary?*

That cap is for each turn on claude.ai. A Claude API request can carry up to 600 images, or up to 100 when the model has a 200k-token context window. The number 20 still matters on the API, though: above 20 images, a lower per-image dimension limit applies to every image in the request. To stay under it on all platforms, resize so that neither dimension exceeds 3,000 px, or keep the request to 20 or fewer image and document blocks. Request size limits can also be reached before the image count is.